Anthropic's customer case study on Binti, titled "Binti modernizes child welfare systems with Claude," features a shorter family licensing process among its headline results. It reports a "20% reduced timeline," with family licensing timelines cut from 110 days to under 90 days. Binti is a technology company that partners with state, county and private child welfare agencies.